To put a picture into the opening message of a Claude Managed Agents deployment managed with Terraform, there are three ways to supply the data: inline as Base64, by reference to an uploaded file, or by web address. The Anthropic Terraform provider names these `base64`, `file` and `url`, and all three are nested under the optional `source` attribute of an `image` block. In the `anthropic_beta_deployment` resource, the full path of that block is `initial_events.user_message.content.image`.

```terraform
image = {
  source = { file = { file_id = "<file_id>" } }
}
```